Coordinate bash, in the solver heuristics of Anthropic's math-olympiad plugin, means putting a geometric configuration into coordinates and computing everything explicitly. The file calls it "Ugly but reliable." Coordinates should be chosen to kill degrees of freedom, with the origin at a center and an axis along a line. For two circles with centers M=(0,0) and N=(d,0) and radii r and R, the intersection points have x-coordinate (r²+d²−R²)/2d.